One HTTP request from inside the workload is enough to obtain the Google-signed token that Claude API Workload Identity Federation (WIF) starts from. The method is `GET`, the header is `Metadata-Flavor: Google`, and the query string is `audience=https://api.anthropic.com&format=full`. The request goes to the identity path of the Google Cloud metadata server, which answers whenever asked:

```text
GET http://metadata.google.internal/computeMetadata/v1/instance/service-accounts/default/identity?audience=https://api.anthropic.com&format=full
Metadata-Flavor: Google
```